An object handed back to a caller may still rely on a stream, an `HttpResponseMessage` or a `CancellationTokenSource`, so library code shouldn't dispose those or wrap them in `using`. Code that reads data has to allow for getting fewer bytes than it asked for, remain asynchronous, and accept the caller's `CancellationToken`. Each library `await` carries `.ConfigureAwait(false)`, and nothing is written to the console apart from the user-facing warnings already sent to `Console.Error`. These expectations are set for contributors to anthropics/anthropic-sdk-csharp in its CLAUDE.md file.